**A teammate archived our production environment in Claude Managed Agents by mistake. What's the call to restore it?**

No such call exists. In Claude Managed Agents (beta), ArchiveEnvironment (`POST /v1/environments/{environment_id}/archive`) moves an environment into a terminal state, and the API has no unarchive operation.

Here is where that leaves you. The archived environment is now read-only. Sessions that were already using it continue, so work in progress is not cut off. New sessions cannot reference it, which means any code that starts sessions against that environment ID needs a different environment. You can make one with CreateEnvironment (`POST /v1/environments`, or `client.beta.environments.create` in the Python and TypeScript SDKs) and point new sessions at its ID. Raw HTTP calls need the header `anthropic-beta: managed-agents-2026-04-01`, which the SDKs add automatically.